**`--workspace-id` in the `ant` CLI**

As a global flag of `ant`, the Claude API's command-line tool, `--workspace-id` takes a workspace ID of the form `wrkspc_...` and sends it as the `anthropic-workspace-id` header. It is meant for API keys scoped to the organization, and it has the same effect as setting the `ANTHROPIC_WORKSPACE_ID` environment variable. Admin API commands are different: they define their own `--workspace-id`, and there the value names the workspace that the command manages.